**Model fallback: who answers, who chooses, and when it applies**

Model fallback is a behavior of self-hosted Claude Managed Agents that exists only with the `anthropic` inference provider. If a safety classifier declines a request, a different Claude model can answer it. Anthropic picks that model, and it might be less capable than the one the agent names. Your server asks for this server-side fallback unless told otherwise, with one exception: agents that pin a region aren't included. A fallback is not reported by any event.